**How do I check whether Claude API prompt caching actually did anything? (TypeScript)**

*I added `cache_control` to my request and it ran fine. How can I tell whether anything was cached?*

Look at the `usage` object on the response from `client.messages.create`. Prompt caching reuses a matching request prefix, and the Claude API TypeScript SDK reports the outcome in three fields:

```typescript
console.log(response.usage.cache_creation_input_tokens); // tokens written to cache
console.log(response.usage.cache_read_input_tokens);     // tokens served from cache
console.log(response.usage.input_tokens);                // uncached tokens
```

A cache hit appears in `cache_read_input_tokens`. The `cache_creation_input_tokens` count covers what the request stored in the cache, and `input_tokens` counts the tokens that were uncached. Log all three over repeated requests that share a prefix to see whether later calls read from the cache.